A trial team deciding where to document how participants will be recruited and retained can use up to three places. General strategies go in the protocol, a separate detailed plan may sit in the manual of procedures (MOP), and site-specific plans could be written into a site-specific standard operating procedure (SOP). This arrangement comes from the NIH/FDA protocol template for Phase 2 and 3 trials that ships with the Clinical Trial Protocol skill in Anthropic's anthropics/healthcare repository on GitHub, under the heading numbered 5.5 and titled "Strategies for Recruitment and Retention."